**Letting teammates join a Claude Enterprise organization by link**

Teammates can't join a non-SSO Claude Enterprise organization through a shared link until the feature is enabled, because it starts out off. There are two paths. Owners and Primary Owners can switch it on under Organization settings > Organization and access. The path available to Admins starts at Organization settings > Members: click "Add member," open the tab labeled "By invite link," and turn on the setting named Invite link.